A small team working in WSL2 has hit odd failures since turning on Bash sandboxing in Claude Code, the feature that runs Claude's shell commands inside a sandbox. The tester's browser won't launch, and a colleague's container build stops. They're hunting for one switch that cures both.

Both failures have a common cause: on Linux and WSL2, programs that create user namespaces, such as Chromium and rootless Podman, can fail in a sandboxed command. Each error has a different fix, though:

- `No usable sandbox!` (Chromium): pass `--no-sandbox`, which turns off Chromium's sandbox for web content.
- `cannot clone: Operation not permitted` (Podman): add a narrow pattern such as `podman build *` to `sandbox.excludedCommands`. Matching commands can run unsandboxed with your own access.
- `unshare: unshare failed: Operation not permitted`: look at the `sandbox.allowNestedUserNamespaces` setting, which can let code escape the sandbox.